**New to Zoom Apps. What's the smallest bit of code that gets the meeting ID and shares the app?**

The quick start in the Zoom plugin's In-Meeting Apps guide (Anthropic's knowledge-work-plugins repository) does both:

```javascript
import zoomSdk from '@zoom/appssdk';

await zoomSdk.config({
  capabilities: ['shareApp', 'getMeetingContext', 'getUserContext'],
  version: '0.16'
});

const context = await zoomSdk.getMeetingContext();
console.log('Meeting ID:', context.meetingID);

await zoomSdk.shareApp();
```

After importing `zoomSdk` from `@zoom/appssdk`, the first call is `zoomSdk.config()`, which declares three capabilities and sets `version` to `'0.16'`. Next, `zoomSdk.getMeetingContext()` returns an object whose `meetingID` field holds the meeting ID. The last step is the call to `zoomSdk.shareApp()`.